# FAQ: What a Budget Does When Several Agents Share a Session

These answers cover multiagent sessions in Claude Managed Agents (beta header `managed-agents-2026-04-01`). In such a session a coordinator agent delegates to subagents, and each agent runs in its own thread, a context-isolated event stream with its own history and model.

**Can I give an expensive research subagent a smaller allowance than the coordinator?**
No. Per-thread caps don't exist. The session budget is a single cap, and every thread draws from it. Its amount is written in cents, so "500" means $5.

**My coordinator and workers use different models. Which price applies?**
Each thread is charged at the price of the model that serves it. The coordinator's model does not set the rate for the workers.

**Does all work halt at the same instant when the cap is hit?**
It doesn't. Threads pause one by one, each with `stop_reason: budget_reached`. One thread may already be paused while another is still completing a request that it had in flight.

**How do I see that a thread paused for budget?**
Watch the session stream for `session.thread_status_idle`, which carries `session_thread_id`, `agent_name` and `stop_reason`. That event covers two situations: the thread is awaiting input, or it is paused at the shared budget. Only `stop_reason` separates them, and it has the same shape as `session.status_idle.stop_reason`, so code that parses the session-level field can parse this one.

**One thread is waiting on `requires_action` and others have hit the cap. Which one counts?**
At the session level, the thread waiting on `requires_action` outranks the budget cap.